On a restaurant-reservation site, a person connecting from Claude submits a form and nothing seems to happen. The browser stays on the site's page when it should move on.

For sign-up from your connector, part of signing in with Claude (a Beta Service), the site's Content Security Policy is the thing to inspect. A `form-action` directive in that policy can block the redirect that follows a form post.

The fix is to add two entries to the existing directive. One is Claude's sign-in origin:

```
https://auth.claude.com
```

The other is the origin of the `redirect_uri` that Claude uses. The reservation developer needs both in `form-action`, alongside whatever the directive already lists. This fix applies only when the policy has a `form-action` directive.